Following a volunteer briefing, a charity coordinator wants to save her action notes as a document inside Zoom and read it back later. She scans the four meeting and recording tools in her Claude setup and finds nothing that writes a document.

She is looking at the wrong server. The partner-built Zoom plugin in Anthropic's knowledge-work-plugins repository bundles separate MCP servers, which are hosted services that offer tools to AI agents. To create or fetch a Zoom Doc, the plugin's `zoom-mcp` skill says to use the dedicated `zoom-docs-mcp` server rather than the main `zoom-mcp` server. The Docs server, at `mcp.zoom.us`, is purpose-built for Zoom Docs creation and retrieval.

Two tools are officially documented on the Zoom Docs MCP page: `create_file_with_content` and `get_file_content`. The plugin's README lists a separate token variable for that server:

```bash
export ZOOM_DOCS_MCP_ACCESS_TOKEN="your_zoom_docs_mcp_access_token"
```